When two callers change an organization's webhook endpoints simultaneously, such as two scripts sending updates through the Admin API at once, a request may be rejected because the other one altered the endpoints at that time. Claude API organization webhooks, a beta feature, report this collision with status `409`. Retrying the rejected request is the fix.